# Comparison: three content attributes in Claude for M365 spans

A content attribute carries text from the conversation or from a tool call. The Claude add-in for Excel, PowerPoint, Word and Outlook can send such attributes to a custom OpenTelemetry collector, which is open to Claude Enterprise organizations and to direct-provider deployments on Amazon Bedrock, Google Cloud Vertex AI, Microsoft Foundry, or an LLM gateway. All three attributes below are truncated to the attribute size cap.

| Attribute | Span | Holds | Full length |
| - | - | - | - |
| `response` | `agent.stream` (a model call) | Text blocks of Claude's reply | `response_chars` |
| `tool.input` | `agent.tool_execution` (a tool call) | Serialized tool input | |
| `tool.output` | `agent.tool_execution` | Serialized tool output | `tool.output_chars` |

`response` and `response_chars` appear only when the collector is delivered by an administrator-managed settings document, such as the one from Claude for Government. The add-in then includes only the content categories that the administrator selected.

For three tools, the input and output take a fixed form:

| Tool | `tool.input` | `tool.output` |
| - | - | - |
| `web_search` | `query` | Number of results, and the API's error code or `ok` |
| `web_fetch` | `url_host` and full `url` | That code, the host, and the page data's length in characters |
| `tool_search_tool_bm25` | `query` | Number of results |

The recorded `web_fetch` address keeps its query string, drops a user name, a password and the part after `#`, and replaces the values of seven specific query parameters with `REDACTED`. When the text is not an `http` or `https` address, `url` is missing and `url_host` is `unknown`. For a PDF, the reported length is that of its base64 text. Web fetch and tool search run only with a Claude account sign-in.